**Q: Data retention page in Claude Console, no Encryption keys section anywhere. What gives?**

Check the dropdown menu at the top of the page and switch it to **Organization**. That is the fix when the section is missing.

**Encryption keys** is where Claude Platform manages customer-managed encryption keys (CMEK), such as a key you created in AWS KMS. It sits on the Data retention page of the Claude Console, at platform.claude.com/data-controls/retention#encryption-keys. The same dropdown is used later to choose a workspace when you attach a key.

Remember the prerequisites too. CMEK must be turned on for your organization, and you need to be an Organization Admin on Claude Platform.